Seeing a commerce agent run before building one is possible with ready-made samples for entertainment, telecom, travel, and retail. When the goal shifts to reproducing that design over your own systems, a Claude Code plugin does the scaffolding. Both are parts of Claude for commerce, an open-source blueprint for shopping and merchant agents built on Claude. Its safety documentation, its setup instructions, and its code are published on GitHub at https://github.com/anthropics/commerce-agents.